Moving a linked Amazon Bedrock project from one profile to another isn't possible under Enterprise Frontier Safeguards (EFS). A platform whose end customer needs a different identity with Anthropic has to onboard that customer again, creating both a fresh project and a fresh profile. Such a switch is meant to be avoided, and where it is needed it must not happen more than once within any 30 days. The record subject to this limit is the end customer's user profile.